A reviewer at a food-truck locator startup is asked to approve a Terraform run. One line in the plan says that a permission on the bucket made for Anthropic "is tainted, so must be replaced." The author assumes that swapping it out is harmless.

The reviewer should reject the run. This is the Google Cloud Storage setup for customer-owned storage in Enterprise Frontier Safeguards (beta) on Claude Platform, and a plan with a tainted grant must not be applied. The next step depends on whether that grant exists in Google Cloud:

1. If it is there, run `terraform untaint` with the grant's address.
2. If it is missing, run `terraform state rm` with its address, then apply again.

Running `terraform taint` or `terraform apply -replace=...` on a grant is also off limits, since changing what the file created can lose data or end Anthropic's access to the bucket.